**Enabling just one tool from a large MCP server**

*Our MCP server exposes lots of tools, and my Managed Agents agent needs only one. I thought a server was all or nothing. True?*

Not true. An `mcp_toolset` entry takes an optional `default_config` covering all tools from that server, plus an optional `configs` array of per-tool overrides. Switch the default off and turn on the tool you need:

```json
{
  "type": "mcp_toolset",
  "mcp_server_name": "tickets",
  "default_config": {"enabled": false},
  "configs": [
    {"name": "get_ticket", "enabled": true, "permission_policy": {"type": "always_allow"}}
  ]
}
```

In `default_config`, `enabled` is true if unspecified, and a `permission_policy` can be set there too. Each override gives the MCP tool's `name` (1 to 128 characters), and its `enabled` and `permission_policy` values win over the default. Send this to `POST /v1/agents` with the beta header `managed-agents-2026-04-01`.